**Is reasoning between tool calls lost when the beta goes?**

No. A developer migrating a tool-using request on Claude Opus 4.6 can drop the beta and still get thinking between one tool call and the next. That capability is called interleaved thinking. Under extended thinking, the Claude API's fixed-budget mode, it required a beta and was limited to some models. Under adaptive thinking it is part of the mode and is always possible. The entry to remove from the betas list is `interleaved-thinking-2025-05-14`.